**I've used plenty of accessibility scanners. Am I right that the Accessfy plugin's /audit command scans at the AAA level?**

You're right. The `/audit` command in the Accessfy Accessibility Checker – WCAG 2.2 plugin for Claude checks a web page or an HTML file for WCAG 2.2 problems, and its listing says the scan is done at AAA, the highest of WCAG's conformance levels. The output includes the score, the gate level, the POUR principles (perceivable, operable, understandable, robust), the standards, and the findings. For Word or PDF documents, the same plugin offers a separate command, `/doc`.